A warehouse-inventory agent was prototyped with a hand-defined tool for looking up stock levels, and with notes that carry over from one conversation to the next. The team now wants to move it onto its Kubernetes cluster with `cma-sandboxes`, Anthropic's Helm chart for Claude Managed Agents (beta), and asks whether both pieces come along.

Only one does. The chart's sandbox pods run the `ant` CLI worker. They support memory stores, the fit for the carried-over notes, with the default sync settings. They don't support custom tools, so the stock lookup can't be served as a custom tool by these pods.

It's worth settling this before installing. Managed Agents offers two other ways to run one sandbox per session, a spawn script and the SDK poller, and the team should check custom-tool support there.